A clinical development scientist is designing a trial that will enroll patients in both Tokyo and Shanghai. He wants to read past product reviews from each country's regulator, find registered trials, and check the Chinese rules on human genetic material.

For Enterprise accounts, the Rhizome AI plugin for Claude covers both countries, translated to English, according to its Claude Marketplace listing. Its Japan PMDA data includes reviews, guidance, the Japanese Pharmacopoeia and jRCT/UMIN trials. Its China NMPA/CDE data includes product reviews, CDE acceptances, guidance, regulations, announcements, consultations, clinical trials (ChiCTR among them) and human genetic resources rules. That last item answers his question about genetic material, while jRCT/UMIN and ChiCTR supply trial records. These Japanese and Chinese sources belong to the 50+ additional databases that the listing reserves for Enterprise accounts.